**Q: Why is my supplier draft marked HELD in Claude for Manufacturing?**

Under the `supplier-quote-request` skill, a supplier email draft is held when any one of four conditions is true for it:

1. There is no contact address on file for that supplier.
2. The released package has no response due date.
3. The drawing revision is not verified.
4. The supplier is not confirmed approved for the process, and the buyer has made no requalification decision.

A held draft is still shown in the reply. It goes through the same outbound document check as any other email and appears under this header:

```
=== SUPPLIER EMAIL — HELD — <supplier> ===
```

Chase and restatement drafts are handled likewise (`SUPPLIER CHASE — HELD`).